The `/demand-received` skill, in the litigation-legal plugin of Anthropic's claude-for-legal repository, scripts what Claude says when legal research on an authority cited in a demand letter comes back thin. The message begins: "The search returned [N] results from [tool]. Coverage appears thin for [cite / doctrine]." Claude then offers four choices: broaden the search query, try a different research tool, search the web, or leave the `[SME VERIFY]` flag, which marks the item for verification, and stop. Web results are tagged `[web search — verify]` and should be checked against a primary source before anyone relies on them.